To see the model's reply on the OpenTelemetry span of a streamed Claude request, two things must be true in the Anthropic SDK. Content mode, which records prompts and responses in place of the default `metadata_only`, has to be on, and the stream has to be read through one specific method. In Rust that method is `create_stream(params).accumulate()`, in PHP `messages->createStream()`, in C# `Messages.CreateStreaming()`, in Java `messages().createStreaming()`, and in Go `Messages.NewStreaming()`. Each of these is that language's counterpart of `messages.stream()`.